**Q: Am I right that reading, editing and removing one on-demand video channel in Zoom Events all go through the same URL?**

Yes. A single Video On-Demand (VOD) channel in the Zoom Events API has one path, built from the hub ID and the channel ID, and the HTTP method selects the operation:

```
GET    /zoom_events/hubs/{hubId}/vod_channels/{channelId}
PATCH  /zoom_events/hubs/{hubId}/vod_channels/{channelId}
DELETE /zoom_events/hubs/{hubId}/vod_channels/{channelId}
```

GET returns the channel's details and is identified as `getVODChannelDetail`. PATCH updates the channel; its operation ID is `UpdateVideoChannel`, which says "Video" where the other two say "VOD". DELETE removes the channel under `DeleteVODChannel`. The Zoom plugin's Events reference, in Anthropic's knowledge-work-plugins repository, gives the base URL as `https://api.zoom.us/v2`.